**"Worse" and "Still worse after a fix" in the merge step**

In Anthropic's single-agent-loop-kit, a merge of two subagents that scores worse is handled by reading the traces of the tasks that got worse before changing anything. The kit names the usual causes as a rule lost in the merged prompt, or a tool description that no longer says when to use it. Claude recommends a fix, and if the person agrees, the fix runs as its own variant with its own comparison. If the result is still worse, Claude recommends reverting and notes what it learned in `PLAN.md`.